Right after starting an upgrade in Claude Code, Ravi notices that he named the model he wanted but never said which folders to touch. His repository for an esports tournament organizer holds a bracket-commentary feature on the Messages API and a separate agent on Claude Managed Agents (beta). He worries that both are being rewritten.

They aren't yet. He ran `/claude-api migrate`, the model-migration subcommand of the `claude-api` Agent Skill, and it asks before it edits whenever the scope is unclear. Naming only the target model is one such case. Ravi chooses among the entire working directory, a subdirectory, or a list of files. The question is the same for Messages API code and Managed Agents code.

He can also state the scope up front:

```text
/claude-api migrate everything under src/ to the latest Claude Opus model
```